# Troubleshooting Claude Tag: Claude answers you but not your teammate

**Symptom**

In one Slack channel, your `@Claude` mentions get replies from Claude Tag. A teammate's mentions in that same channel get a refusal or nothing.

**Background**

A missing Claude account is not the explanation. Sending a mention in a channel requires neither a Claude account nor a seat, so by default everyone in the workspace can use Claude there. An organization can narrow this with the member access setting, and then Claude declines members who fall outside the restriction.

**Diagnosis**

Ask the teammate to mention `@Claude` personally and to pass on the exact wording of whatever comes back. That wording identifies the problem.

* **The reply talks about permissions or access.** Your organization limits who can use Claude. Point your admin to the member access setting.
* **The reply talks about guests.** This is a separate case from the member access restriction and has its own fix.
* **There is no reaction and no reply.** That result is unusual when Claude works for you in the same channel. Tell your admin exactly which channel and which person are affected.

**Who the admin is**

For these fixes, the admin is the person who manages your organization's Claude account at claude.ai. Don't assume that this is your Slack administrator, because the two roles often belong to different people. Whoever set Claude up in your workspace is the one to ask if you're unsure.